**Running calls and result impersonation**

A running call, in async tools on the Claude Messages API, is a tool call that the application has answered with `status: "running"` and whose outcome it hasn't sent yet. In that period Claude may use other tools, and their output can contain text that resembles the missing outcome. Claude sometimes accepts such text as the genuine result. The API has no way to prevent that, which leaves the application to plan for it.